**Q: I opened a PR and the pull request review crew flagged something I think is a false alarm. Can I wave it off myself, or does a maintainer have to?**

You can do it yourself, provided you have write access. In the `pr-review-crew` quickstart from anthropics/claude-quickstarts, anyone whom GitHub reports as having write, maintain or admin access to the repository may set a finding aside, and the pull request's author is included. Post a comment whose first line is the command, the finding's name and then your reason:

```
/crew dismiss B2 <your reason>
```

Here B2 is the name the crew gave that finding in its comment. Bots cannot dismiss findings, and neither can people who have only read or triage access.